**From memory I'd authenticate with a bearer token and skip any beta flag. Is that right for direct HTTP calls to Claude Managed Agents?**

The common header set differs on both points. Raw HTTP requests to Managed Agents send the API key in `x-api-key`, and they include a beta header. The four headers are:

```
anthropic-beta: managed-agents-2026-04-01
anthropic-version: 2026-10-21
x-api-key: <your API key>
Content-Type: application/json
```

`anthropic-beta` names the Managed Agents beta, `anthropic-version` names the API version, and `Content-Type` marks the body as JSON. The two dates are different values for different headers, so take care not to swap them. Calling the API this way suits developers who need raw HTTP requests or who are working without an SDK, and the same four headers serve environment, agent and session creation.